To check which acquisition lots a user has assigned to a disposal in TRES Finance, Claude looks at the existing spec-ID (specific lot disposal) rules. The results show the `outflowSubTransaction`, the `disposedLotSubTransaction`, the `amountToDispose` and the `priority` of every rule, and `outflowSubTransaction_In` narrows them to chosen outflows. The tres-cost-basis skill of the TRES Finance plugin for Claude Code retrieves them with the `costBasisSpecIdRule` query.

```graphql
costBasisSpecIdRule(outflowSubTransaction_In: $outflowSubTransaction_In) {
  results {
    outflowSubTransaction { id amount timestamp }
    disposedLotSubTransaction { id amount timestamp }
    amountToDispose
    priority
  }
}
```